**I'm writing onboarding steps for my team. Draft line: "Copy the service's API key and save it in the vault for its MCP server." Accurate?**

Change that line, because it is typically wrong for hosted MCP (Model Context Protocol) servers. MCP auth tokens and REST API tokens belong to different auth systems. Hosted servers such as `mcp.notion.com` and `mcp.linear.app` typically require OAuth bearer tokens, not the service's native API keys.

For Claude Managed Agents, the step should tell teammates to obtain the OAuth bearer token that the MCP server accepts and store it as a vault credential whose `mcp_server_url` matches that server. Add a warning too: an invalid credential doesn't fail session creation. It surfaces as a `session.error` event that describes the MCP auth failure.